The ap-processor skill in Anthropic's small-business plugin treats a card charge from Ramp or Expensify as already paid. Its coding rules tell Claude to code the charge, meaning assign it to the right account, but not to stage a payment for it. The warning attached to the rule is that paying it again is a real duplicate payment.